April 23, 2026 is the date on which Anthropic's claude.com changelog said that agents could now hold on to what they learn between sessions. The release stage given that day was public beta, and the account type listed was API. The capability being released was memory for Claude Managed Agents, and the changelog filed the entry under the feature name Memory.